Marco designs catalogues and needs the product photos out of a supplier's PDF. He has been rendering every page as a picture, which is slow, and he does it at full quality even when he only wants a quick look.

Two tips in the pdf skill reference of the research agent, in Anthropic's claude-agent-sdk-demos repository, address his case. The reference says `pdfimages` is much faster than rendering pages for image extraction, so Marco can use that tool when the photos are what he is after. It also advises low resolution for previews and high resolution for final output.

Where he still renders pages, resolution is set by the `scale` argument in the reference's examples for pypdfium2, a Python PDF rendering library. There `page.render(scale=2.0, rotation=0)` is marked as the higher resolution setting.